**One product, two Claude surfaces, different refusal handling**

A company runs a chat feature on the Messages API and an automation on Managed Agents. For the chat feature, the API can rerun a refused request on a second model, as a beta, whether the traffic goes to the Claude API or to Claude Models on Google Cloud (Anthropic managed). The automation can't use that mechanism and needs a separate way to deal with a refused turn. The mechanism is server-side fallback, and the Messages API is the only API that offers it.